`display: "summarized"`, placed inside the `thinking` parameter next to `type: "adaptive"`, opts a Claude API request in to receiving thinking text. It is needed because the default is omitted, meaning empty thinking text, on Fable 5/5.1/5.2, Mythos 5/5.1/5.2, Opus 4.7 and later, and Sonnet 5 and later. This TypeScript stream prints the summary.

```typescript
import Anthropic from "@anthropic-ai/sdk";

const client = new Anthropic();

const stream = client.messages.stream({
  model: "claude-opus-5-6",
  max_tokens: 64000,
  thinking: { type: "adaptive", display: "summarized" },
  messages: [{ role: "user", content: "Solve this logic puzzle" }],
});

for await (const event of stream) {
  if (
    event.type === "content_block_delta" &&
    event.delta.type === "thinking_delta"
  ) {
    process.stdout.write(event.delta.thinking);
  }
}
```